**Decision guide: should this device go on the page?**

Several familiar web design devices are allowed by the frontend-design skill (anthropics/claude-plugins-official) only under a condition. The questions below apply the conditions that it gives Claude.

**Does the brief fix the visual direction?** If so, follow it exactly. The brief's own words always win, even when they ask for one of the five looks that the skill lists as traits of AI-generated design, such as a broadsheet-style layout. If an axis is left free, do not spend it on one of those looks. They are legitimate for some briefs, but they are defaults rather than choices.

**Is the big-number hero the best opening?** The hero is what viewers see first. A big number, small label, supporting stats and gradient accent make up the default treatment, so use it only if it is truly the best option. The aim is to lead with whatever is most characteristic of the subject's world, whether as a headline, image, animation, live demo or interactive moment.

**Is the content a sequence?** Markers such as 01 / 02 / 03 suit a stepped process or a timeline. If the content is not really a sequence, leave them off.

**Does the border, divider or label tell the reader something?** Outlines, borders, numbering, eyebrows, dividers and labels should encode useful information about the content. If one only decorates, it fails the test.

**Who triggered the motion?** Motion that answers a person's action, such as opening, expanding or confirming, is welcome when it shows what changed. Motion the user did not trigger should be sparing and used only to draw attention. One page-load sequence or one reveal lands better than scattered effects, while fade-and-slide-up entrances on each section and hover transitions on every card read as AI-generated.